`streamIdleTimeout` deals with stalled streams in the Anthropic PHP SDK. Its value, in seconds, is the length of time that a Claude API stream which has already started may deliver no data before it fails. The default limit is 5 minutes. Like other request options, it can be set on the client or on one request. This client allows two minutes without data:

```php
use Anthropic\RequestOptions;

$client = new Client(requestOptions: RequestOptions::with(streamIdleTimeout: 120));
```